A 3D-printing shop's job preparer reports success, but one model file was never moved to the print queue. The operator saw no approval prompt and no error in the main feed.

A denied call explains this when a Claude Managed Agents session (beta, header `managed-agents-2026-04-01`) uses the `auto` permission policy. If the server denies a subagent's tool call under `auto`, nothing is cross-posted to the primary thread, the session-level stream. The event and its error tool result appear only on the subagent's own thread stream, `/v1/sessions/{session_id}/threads/{thread_id}/stream`. The subagent keeps running after the denial.

To see such denials live, open that stream. In Python:

```python
with client.beta.sessions.threads.events.stream(
    thread.id,
    session_id=session.id,
) as stream:
    for event in stream:
        print(event.type)
```

The stream doesn't replay earlier events, so for a finished job use `client.beta.sessions.threads.events.list(thread.id, session_id=session.id)`.